Some companies that serve Claude to customers skip both the eligibility check and the eligible mark on user profiles (the API records that distinguish one customer's requests from another's). This happens when Anthropic has told the company that its customers apply directly to Anthropic. In that arrangement the encryption key and the safety data bucket sit with each customer. It is the direct application route for Enterprise Frontier Safeguards (EFS), which is in beta for customer traffic.